To know who a plant is and what it has connected, Claude for Manufacturing skills read a fixed list of fields. Identity is covered by Company, Sites, Configured and Profile version (2 in the template). Data access is covered by Connectors live, Connectors not live, Export folder and Export refresh. The rest are Standards certified to, Templates on file, Templates missing, Report depth, Rates and Gaps open. Sample closing lines look like this:

```markdown
- **Report depth:** full
- **Rates:** see Commercial rates - state per rate, values shown only on internal artifacts
- **Gaps open:** 4
```

These fields make up the template for the `## Plant context` block.